**Defaults of `multiagent_20261001`**

`multiagent_20261001` is a type for the `multiagent` block in Claude Managed Agents (beta), the block that lets an orchestrator agent delegate work. It enables two features by default. The first is inline agents, which the orchestrator defines itself and which run on the orchestrator's model. The second is workflow runs, in which the orchestrator writes a program and the server executes it to run many agents and combine what they return.